Microsoft Foundry (hosted on Azure) supports async tools, which let an application mark a slow Messages API tool call as running and return its outcome later, on seven models only. They are Claude Opus 5.5, Claude Opus 5, Claude Opus 4.8, Claude Sonnet 5.6, Claude Sonnet 5.5, Claude Sonnet 5, and Claude Haiku 5.5. No Claude Fable or Claude Mythos model appears, and neither does Claude Opus 5.6. Microsoft Foundry (hosted on Anthropic) has the longer list of 14 models.